`404` and `503` are two responses from the Compliance API's beta endpoint for deleting Claude Tag sessions (Enterprise plan, API enabled) that don't confirm a deletion. With `404`, the call deleted nothing and the session can still exist, so check the ID and that the Compliance Access Key covers the session's organization. With `503`, the session might not be deleted. Send the request again if the response's `x-should-retry` header is `true`.